After a weekend maintenance window, Hana suspects a colleague changed the port or the app ID on the team's code server connection. She wants the earlier values, and nobody wrote them down.

The Compliance API stores them for settings that changed. A `ghe_configuration_updated` activity from `GET /v1/compliance/activities` records an admin's update to a GitHub Enterprise (GHE) configuration with five previous/new pairs:

- `display_name` and `previous_display_name`
- `github_app_client_id` and `previous_github_app_client_id`
- `github_app_id` and `previous_github_app_id`, both numbers
- `is_active` and `previous_is_active`, both booleans
- `port` and `previous_port`, both numbers

Each pair is recorded only when that setting changed in the update. Hana filters with `activity_types[]=ghe_configuration_updated`, finds the weekend's entries by `created_at`, and reads `previous_port` and `previous_github_app_id`. A pair that wasn't recorded belongs to a setting the update left alone.